**How `_SUPPORTED_CAPABILITIES` overrides feature detection in Claude Code**

`_SUPPORTED_CAPABILITIES` variables, such as `ANTHROPIC_DEFAULT_OPUS_MODEL_SUPPORTED_CAPABILITIES`, tell Claude Code which features a model pinned on a third-party provider supports. Once one is set, listed capabilities are enabled and unlisted ones are disabled for the matching pinned model. Left unset, Claude Code falls back to built-in detection, which compares the model ID with known patterns. Amazon Bedrock ARNs and custom deployment names often fail that comparison, so features like effort levels and extended thinking stay off even though the model supports them.